The scheduled Field monitor deployment in Claude Managed Agents tells its agent what to do with one sentence: "Run your scan for the past 7 days and write this week's digest." That sentence is wrapped in a `text` block, placed in the `content` of a `user.message` event, and listed in the deployment YAML under `initial_events`.

```yaml
initial_events:
  - type: user.message
    content:
      - type: text
        text: |-
          Run your scan for the past 7 days and write this week's digest.
```